A product owner, Sofia, hears her developers say they already "use AI for coding" and asks why anyone would want a different kind of tool. Aren't they all the same?

The FAQ in Anthropic's article on agentic coding draws a distinction she can use. Traditional AI coding tools suggest individual functions or code snippets based on immediate context, and the developer still handles integration, testing, and making sure the code follows project conventions. Agentic coding tools, by the FAQ's account, understand the entire project, plan implementation approaches, and execute complete workflows autonomously. What they deliver is tested, integrated features that follow the team's established patterns. Sofia can sort her team's tools by asking who does the integration and testing: if it is still the developer, the tool fits Anthropic's description of a traditional one.